A product manager wants dashboards built on data from several public clouds, but she is not an engineer and assumes she must wait for one.

Rakuten has a name for people who do such work themselves. Yusuke Kaji, its General Manager of AI for Business, calls power users of Claude Managed Agents "Galileo," meaning that they contribute across domains far beyond a single specialty or discipline. His example was product manager Shoko Sakamoto. By herself, she used agents to build FinOps pipelines across multiple public clouds: fetching data from their APIs, building dashboards from scratch to monitor trends, and implementing customized views for various stakeholders. She also set up ambient agents with observability skills, which tracked anomalies in the products she managed and notified her when something came up.